One particular YouTube video about home bike repair has caught the attention of a shop owner who makes tutorials of his own. He wants to study it closely: its numbers, its spoken words, the viewer reactions and what else resembles it. He asks which tools Claude would have for work at the level of a single video.

The vidIQ connector for Claude lists these video-related tools in its marketplace listing:

```
vidiq_video_stats
vidiq_get_videos_by_ids
vidiq_video_transcript
vidiq_video_comments
vidiq_similar_videos
vidiq_similar_thumbnails
```

The names track his questions. `vidiq_video_stats`, `vidiq_video_transcript` and `vidiq_video_comments` match the performance data, transcripts and comments that the listing says vidIQ lets Claude research on YouTube. Two names refer to similarity, one for videos and one for thumbnails, the preview images shown for videos. The sixth tool is `vidiq_get_videos_by_ids`.